**The deal-sourcing skill in Claude for Financial Services**

Anthropic's GitHub repository anthropics/financial-services contains vertical plugins, which bundle skills, slash commands and data connectors by financial-services vertical. The private-equity plugin includes a skill named `deal-sourcing`. It describes a private equity (PE) workflow with three jobs: discovering target companies, checking the firm's CRM (its record of contacts and relationships) for existing ties, and drafting personalized outreach emails to founders. It is meant for use when sourcing new deals, prospecting companies in a sector, or reaching out to founders.

The skill's description lists five phrases that trigger it: "find companies", "source deals", "draft founder email", "check if we've seen this company" and "outreach to founder".

Its work is organized as a 3-step sourcing pipeline:

1. **Discover Companies** researches and identifies potential targets based on the user's criteria.
2. **CRM Check** establishes, before outreach, whether the company or founder is already known to the firm.
3. **Draft Founder Outreach** produces personalized cold emails to founders or CEOs.

The user keeps control at three points. The skill instructs Claude always to present the shortlist of companies for review before it drafts any email. It forbids sending an email without the user's explicit approval. And when the user's firm introduction or investment criteria aren't clear, it tells Claude to ask before drafting. These rules match the repository's README, which says its agents draft analyst work product for review by a qualified professional and that every output is staged for human sign-off.